Extracted text is the form in which claude.ai stores certain chat attachments, including some Word, PowerPoint and PDF uploads. For an attachment stored that way, the file content endpoint of Anthropic's Compliance API returns the extracted text. The original file is not included in the Compliance API. The behavior depends on how claude.ai stored the attachment, so it affects some uploads in those formats and not necessarily all of them.